Getting a session to check the machine's loopback mode again on Windows takes a call to `reset()` followed by `initialize()`. Switching the mode for just one command is not possible, nor is switching it through `updateConfig()`. Anthropic Sandbox Runtime (srt), whose Windows support is in alpha, refuses those attempts exactly as it refuses a session whose requested mode differs from the install: with `wfp_loopback_mismatch`.